`dormant` is the status that the Core Maintainers give to a Model Context Protocol (MCP) Specification Enhancement Proposal (SEP) that has no sponsor after 180 days. Its PR is closed at that point. Dormant does not mean rejected, and the proposal can be revived: it needs to find a sponsor and have its PR reopened, and doing so returns the SEP to `draft`, the status for a sponsored proposal under informal review.